`hosting/modal/teardown.py` cleans up the Modal tier of the Claude Cookbook recipe "Hosting your agent", where a Python Claude Agent SDK research agent runs in a Modal sandbox. The script terminates the sandbox and deletes the `research-agent-sessions` volume so that idle resources are not billed. Teardown is separate from scale-to-zero, the behavior in which Modal scales the sandbox to zero whenever nothing is calling it.

```bash
python hosting/modal/teardown.py
```